Anthropic reviews each day's objects for deletion for only a limited number of days, so anything it hasn't deleted in that window remains in a customer-owned Amazon S3 bucket in the Enterprise Frontier Safeguards (EFS) beta. That is how leftovers arise under `slab/`. A second group accumulates continuously because Anthropic's software never deletes it. The setup files include no lifecycle rule for either group, and the prefix holding the ever-growing one is `slab-manifest/`.